Keep cookies set to Until quit stopped a new behavior of the built-in browser in Claude Desktop v20.10192.0 (2026-12-29) for third-party (3P) deployments. In Code sessions on the user's computer, that browser began keeping users signed in to websites after they quit Claude, and it shared those sign-ins with their tasks. Until quit remained the default in HIPAA-ready organizations.